**10,000 tools and 4 MB, each applied twice**

Two ceilings on count and two on size constrain tools in the Claude Messages API's `inline-tools-2026-09-15` beta. The 10,000 figure caps deferred tools and, separately, tools defined after the first user message, both measured by what is available after any message. The 4 MB figure (4,194,304 bytes) caps the combined definitions sent after the first user message that are still available after any message, and also the rendered tool text. Exceeding any one returns a 400 error whose `error.details.error_code` is `available_tools_limit_exceeded`.